`session_history` is where the bar-prep-questions skill of Anthropic's claude-for-legal law-student plugin appends session results in `study-plan.yaml`. An entry has seven fields:

```yaml
session_history:
  - date: 2026-05-08
    subject: Evidence
    type: bar-prep-mbe
    n_questions: 10
    score: 6
    weak_subtopics: [hearsay-exceptions, character-evidence]
    jurisdiction_mode: mixed  # or ube / state-specific
```

If no `study-plan.yaml` exists, the history is written to `~/.claude/plugins/config/claude-for-legal/law-student/session-history.yaml`, so that future sessions can still be weighted appropriately.